**Building an error map for our Claude Managed Agents client. Which requests can come back with `workflow_run_open`?**

The code appears in `error.details.error_code` on a 400 when a workflow run (an execution of an agent-written multi-agent program) hasn't ended yet. In the beta, these requests are affected:

- **Updating the session's `agent`:** returns it while any run is open, even a paused one.
- **Archiving one of a run's threads:** returns it while that run is open, running or idle, unless the server has already archived the thread. You have nothing to do here, because the server archives a run's threads itself.
- **Archiving or deleting the session:** might return 400, whatever the session's status, and the code can be `"workflow_run_open"`. The request might also succeed, so handle both results.